**Q: I keep hearing that EvenUp is careful about what it spends on AI. Did they build anything in-house to help them decide which models to use?**

Yes. The team led by Emre Yamangil, Principal Machine Learning Engineer at the personal injury legal AI company EvenUp, used Claude to build an AI cost-and-forecasting system. According to Anthropic's customer case study on EvenUp, that system came to steer the company's model decisions. It fits how EvenUp treats spending in general: the company tracks the cost of every task, so a spike can be traced to its cause within a day. Yamangil summed up the approach as "Cost is something you engineer."